**Questions and answers: SOX testing with the Finance & Accounting plugin**

*Which command in Anthropic's Finance & Accounting plugin handles SOX (Sarbanes-Oxley) compliance testing?*

That command is `/sox-testing`. It generates three things: sample selections, testing workpapers and control assessments.

*What does a typical run look like?*

The plugin's README gives a three-step example for the quarter 2024-Q4. Two of the steps are commands:

```
/sox-testing revenue-recognition 2024-Q4
/sox-testing procure-to-pay 2024-Q4
```

Revenue control testing workpapers come from the first command, and the second tests procurement controls.

*What is left for the user to do?*

In the third step of that example, the user reviews the sample selections and documents the test results.

*Does a skill cover the methodology?*

Yes. The `audit-support` skill covers SOX 404 control testing methodology, sample selection, documentation standards and deficiency classification. It is separate from the `close-management` skill, whose subject is the month-end close: the checklist, task sequencing, dependencies, status tracking and common close activities by day.

*Can generated workpapers go straight into audit documentation?*

The README says they should be reviewed first. It states that the plugin assists with finance and accounting workflows but provides no financial, tax or audit advice. Audit documentation is one of three uses it names, alongside financial reporting and regulatory filings, before which qualified financial professionals should review all outputs.